**Q: In a Claude Code mod, can I stop a finished subagent from being woken up again? Or at least switch it to another model when it resumes?**

You can stop it, but you can't switch the model. On v2.1.299 or later, your `agent.spawn` hook sees the resumed run with `e.resume` set, and returning `{ deny: reason }` refuses it:

```js
if (e.resume) return { deny: 'Start a new subagent instead.' }
```

The run doesn't start, and the subagent stays as it was. If a `SendMessage` call requested the run, Claude reads `a plugin declined the resume:` followed by your reason as that call's result. Changes passed to `next` for a resumed run, such as a different `model`, are ignored by Claude Code.